Two colleagues at a logistics firm disagree. Sam only wants Claude to lay out meeting notes his way and thinks that is too small to save. Lucía wants Claude to gather figures from several places, analyze them and write a monthly report, and suspects that is too large.

Both tasks fit Skills, Claude's feature for packaging an approach so that it is applied automatically. Skills range from simple formatting rules to complete workflows that pull data from multiple sources, analyze it and generate reports.

Size is not the test. The time to create a skill is when a person has figured out how a task should be done and wants Claude to follow that approach consistently. Sam and Lucía each describe their settled method to Claude, which builds the skill file. On Team and Enterprise plans, an organization Owner controls Skills and Code execution and file creation.